Data that a Claude API workspace has encrypted under a KMS key depends on the stored config for that key to be decrypted. For that reason the config's provider fields are effectively fixed from the moment any workspace references it. The config itself lives at organization scope, with Workspaces attaching to it, and is known as a CMEK external key config, returned as an `ExternalKey` object.